A procurement specialist keeps a list of her firm's software subscriptions and must work out which of them may not receive Thomson Reuters material that lawyers retrieve in Claude. The Usage Terms on the CoCounsel Legal connector's listing page prohibit providing Thomson Reuters content to another "Professional AI Tool," and they define that term.

A Professional AI Tool is "a third-party application or service whose primary purpose is to perform legal, audit, tax, compliance, or accounting research, analysis, drafting, summarization, automation, or similar tasks using artificial intelligence."

She can put the parts of that definition to each subscription as questions. Is it a third-party application or service? Is its primary purpose work in legal, audit, tax, compliance, or accounting matters? Does it carry out research, analysis, drafting, summarization, automation, or similar tasks using artificial intelligence? A product that meets the definition must not be given the content.